**Is `ip_ranges_version` a counter that goes up on each save? I restored an old Claude IP allowlist and got the old version back.**

It isn't a counter. In the Admin API's IP allowlist endpoints (beta), the version depends only on the ranges, so identical lists have the same version whether the allowlist is on or off.

Send the version from your read with each write. Two different 409s can come back:

- `ip_allowlist_version_mismatch`: your version doesn't match the stored list. Read the list again, reapply your change to it and send the result.
- `ip_allowlist_busy`: another change to the organization was in progress. Wait a few seconds and send the request again.